**Supplying input files when scheduled work runs in your own sandbox**

Staging files for the session is how a self-hosted session in Claude Managed Agents (beta) receives its own inputs. Attaching a `file` or `github_repository` resource won't serve that purpose, because self-hosted environments accept `memory_store` resources only. Running the agent on a schedule doesn't lift the restriction, since scheduled deployments aimed at a self-hosted environment follow that rule as well.